**Decision Guide: Before Joining a Zoom Video SDK Session in the Browser**

These questions draw on the `video-sdk/web` skill in the partner-built Zoom plugin for Claude, found in Anthropic's knowledge-work-plugins repository.

**Is this a custom video session or a real Zoom meeting?** The Zoom Video SDK for Web skill applies to custom video sessions. If the goal is a custom UI around an actual Zoom meeting, it is the wrong skill, and Claude is told to route the user to the Meeting SDK web component-view skill at `meeting-sdk/web/component-view/SKILL.md`.

**Are the prerequisites in place?** You need an SDK Key and Secret from the Zoom Marketplace, a JWT token signature produced on your server, and a modern browser. The listed minimums are Chrome 80, Edge 80, Firefox 75 and Safari 14.

**Can this browser handle the session?** Ask the SDK before calling `init`. `ZoomVideo.checkSystemRequirements()` reports compatibility for `audio`, `video` and `screen`. `ZoomVideo.checkFeatureRequirements()` splits features into `supportFeatures` and `unSupportFeatures`.

```javascript
const compatibility = ZoomVideo.checkSystemRequirements();
console.log('Audio:', compatibility.audio);
console.log('Video:', compatibility.video);
console.log('Screen:', compatibility.screen);

const features = ZoomVideo.checkFeatureRequirements();
console.log('Supported:', features.supportFeatures);
console.log('Unsupported:', features.unSupportFeatures);
```

**Do you need to reduce failed starts?** If so, add the optional readiness gate, which the skill recommends for reliability. The Zoom Probe SDK runs browser, device and network diagnostics ahead of `client.join(...)`. Evaluate the outcome against a policy of `allow`, `warn` or `block`, and begin the Video SDK join only when the policy allows it.